`updated_at_gte` is the Python SDK keyword for the `updated_at[gte]` filter when listing Safety Cases through Anthropic's Safety Cases API, a beta part of the Compliance API. On the Claude API, the client authenticates with a Console Admin API key held in `ANTHROPIC_ADMIN_KEY`.

```python
import os
import anthropic

client = anthropic.Anthropic(api_key=os.environ["ANTHROPIC_ADMIN_KEY"])

cases = client.beta.compliance.review.cases.list(
    updated_at_gte="2026-11-23T18:15:34Z",
    order_by="updated_at",
    order="asc",
    limit=100,
)

for case in cases:
    print(case.id, case.status.type, case.updated_at)
```

Here `limit=100` sets the page size and doesn't cap the total, because the `for` loop fetches more pages automatically.